**`high`, `xhigh` and `max` side by side**

These are the upper three levels of the effort parameter, the Claude API setting that weighs intelligence against token spend, as they apply to Claude Sonnet 5.

* `high` is the default and strikes a balance between token usage and intelligence for most use cases.
* `xhigh`, meaning extra high, is the recommended choice for the hardest coding and agentic use cases.
* `max` delivers absolute maximum capability and places no constraints on token spending.